# Questions and answers on the limits of Claude Code's safeguards

**Can an allow rule let Claude Code delete the working directory without asking?**
Not in the `default` permission mode, with one exception. Claude Code requires approval for an `rm` or `rmdir` command that it recognizes as removing the working directory or some other critical path, and a matching allow rule does not waive the requirement.

**What is the exception?**
The sandbox has an auto-allow mode. While it is in effect, some critical-path removals that occur in inline scripts proceed without that approval.

**Does the approval prompt confine the agent to certain files?**
It does not. The prompt is a permission gate on recognized removal commands, which is different from a sandbox. Operators who want to determine what the agent can write should use filesystem controls.

**Does a malicious webpage reach the context through web search?**
Claude Code summarizes web search results instead of placing the raw content directly in the context. This reduces the risk of prompt injection, meaning instructions embedded in content the agent processes. It is a reduction and covers search results; files and user input are other routes by which content can influence the agent.

**Why would an agent attempt a harmful command at all?**
Unintended actions come from prompt injection or from model error. Claude models are designed to resist this, and the system card for the deployed model has the evaluation details. Layering controls, known as defense in depth, is still good practice for Claude Code and Agent SDK deployments.